**Up to 64,000 output tokens per worker request**

A limit of 64000 tokens, the worker's own system prompt, the shared effort level, two tool definitions, the running history and a timeout make up each request that a parallel worker sends in Anthropic's Python orchestration mode example for the Claude API. The reply's content joins the history under the assistant role before the next step is chosen.

```python
with client.messages.stream(model=model, max_tokens=64000, system=subagent_system,
        output_config={"effort": EFFORT}, tools=[BASH_TOOL, REPORT_TOOL],
        messages=messages, timeout=REQUEST_TIMEOUT_SECONDS) as stream:
    response = stream.get_final_message()
messages.append({"role": "assistant", "content": response.content})
```

The Python SDK method that carries these arguments is `client.messages.stream`, used as a context manager.